The `/review-contract` skill in Anthropic's Legal Productivity Plugin includes an instruction for contracts written in a language other than English. Claude is told to note that the contract is not in English and then to ask the user which of two things they want: a translation, or a review in the original language. The choice between those options rests with the user.